`windows.proxyPortRange` is a Windows-only setting of the Anthropic Sandbox Runtime (srt). It holds an inclusive `[low, high]` port range, and srt's JS proxies bind inside it. The value must match the range passed to `windows-install --proxy-port-range`, whose default is `[60080, 60089]`. The reason is that the WFP loopback PERMIT, the filter rule that permits loopback traffic, only covers that range. A setting that matches the default install looks like this:

```json
{ "windows": { "proxyPortRange": [60080, 60089] } }
```